Producers at a community radio station watch show notes stream in from Claude, and the studio's patchy network sometimes cuts the text off halfway. The developer wants to detect that moment and offer a "start again" button. Each Claude API SDK reports a connection that drops in mid-stream differently:

- **Java:** `AnthropicIoException`, which also covers connection failures and client timeouts.
- **Ruby:** `APIConnectionError`, the class for every connection failure.
- **Rust:** `StreamError::Connection(error)`, where `StreamError` is the type for a stream that fails after it starts.
- **Go:** a non-`nil` `err` that isn't a `*anthropic.Error`, the SDK's only error type.

PHP needs extra care, because its SDK has no class for a dropped stream. Either the HTTP client's own exception is raised or nothing is. When the server closes the connection in mid-stream, a PHP stream ends with no error, so the code should check that a `message_stop` event arrived.